Step 2 of account setup, enabling the services, is where setup resumes for each additional Google Cloud project in Claude Models on Google Cloud (Anthropic managed). Every project has its own Anthropic organization, so finishing setup in one project doesn't finish it in another. In the new project, enable both services, then continue with the remaining steps, which include clicking **Activate** on the Claude page in the Google Cloud console to set up the organization.

```bash
gcloud services enable claude.googleapis.com \
  anthropic-managed-claude.cloudpartnerservices.goog \
  --project=my-project-id
```